`TypedDict` covers the request side of the Anthropic Python SDK's type system: nested request parameters use this dictionary type from Python's `typing` module. Pydantic models cover the response side. Each response model has helper methods for conversion, with `to_json()` returning a JSON string and `to_dict()` returning a dictionary.

```python
message = client.messages.create(...)

# Convert to JSON string
json_str = message.to_json()

# Convert to dictionary
data = message.to_dict()
```